**I set the model to `claude-sonnet-4.6` and the Claude API says not found. Isn't that how the version is written?**

The ID uses a hyphen where you put a dot. The correct value is `claude-sonnet-4-6`, and `claude-sonnet-4.6` is a typo that results in a 404 `not_found_error`. Change the `model` field in your request body:

```json
{
  "model": "claude-sonnet-4-6"
}
```

That snippet shows only the field to fix; `max_tokens` and `messages` are required too. To avoid this mistake, copy exact model IDs from the models documentation. Aliases are accepted as well, for example `claude-opus-5-6`.